A training coordinator runs questionnaires through Zoom and wants an analyst to pull the responses into a spreadsheet each month. The analyst asks which permissions the app needs, and whether a plain version without a suffix exists.

In the granular scopes reference bundled with the Zoom plugin (Anthropic's knowledge-work-plugins repository), Zoom Survey Management has four endpoints, all read-only, and each is listed only with `:admin` and `:master` scopes. No unsuffixed form appears. The base names are:

- Get surveys: `survey_management:read:list_surveys`
- Get survey info: `survey_management:read:survey`
- Get survey instances: `survey_management:read:list_survey_instances`
- Get survey answers: `survey_management:read:list_survey_answers`

To fetch responses, the analyst requests `survey_management:read:list_survey_answers:admin` or `survey_management:read:list_survey_answers:master`, and adds the matching scope for any of the other three calls the report makes.